**Lab exercise: write a file in one Claude request, read it in the next**

*Goal.* Confirm that a code execution container (the Anthropic-hosted sandbox behind Claude's code execution tool) keeps files across requests, then predict how the read would look when streamed.

*Part 1.* Run this Python SDK script.

```python
client = anthropic.Anthropic()

first = client.messages.create(
    model="claude-opus-5-6",
    max_tokens=4096,
    messages=[{"role": "user", "content": "Save ten random integers to '/tmp/sample.txt'"}],
    tools=[{"type": "code_execution_20250825", "name": "code_execution"}],
)

second = client.messages.create(
    container=first.container.id,
    model="claude-opus-5-6",
    max_tokens=4096,
    messages=[{"role": "user", "content": "Print the sum of the integers in '/tmp/sample.txt'"}],
    tools=[{"type": "code_execution_20250825", "name": "code_execution"}],
)

print(second.to_json())
```

Both calls declare the tool. The second one omits the earlier conversation, so `container=first.container.id` is its only link to the file. Finish within 30 days of the container's creation, because an expired container cannot be reused.

*Part 2.* Suppose the second request body also set `"stream": true` and Claude read the file with a Bash command. List the code execution events in order.

*Answer.*

1. A `content_block_start` event opens a `server_tool_use` block named `bash_code_execution`.
2. The command arrives as partial JSON, in `content_block_delta` events whose delta type is `input_json_delta` and whose text is in `partial_json`.
3. A pause follows while the command executes.
4. A single `content_block_start` event delivers a complete `bash_code_execution_tool_result` block. Its `tool_use_id` equals the call's `id`, and its `bash_code_execution_result` content provides `stdout`, `stderr`, `return_code` and `content`.